For a Claude-powered lesson-plan generator, a contractor delivers a lead-and-assistant pair of models and reports that it undercuts the production setup, which runs one model at an effort level nobody ever tuned. The product manager wonders whether that comparison settles it.

It doesn't, because the baseline is too easy. In an eval-driven cost-reduction search, a multi-model topology (any team of models) is judged against the model×effort frontier: the best cost-and-score points that single models reached at various effort levels during Step 2 of the search order. The test question is whether the team beats what the effort dial gives for free.

The manager plots the pair's cost and score beside those Step 2 results. If one model at some effort level does as well for the money, the pair fails the bar and isn't adopted.